A wine merchant's pairing assistant on the Claude API must stay "about as good as now" while getting faster. The developer finds that phrase impossible to check, and is tempted to skip any setup that sounds likely to be worse.

Rule 2 of a measured latency search (many latency changes weighed on an eval) turns the phrase into a number and a test. The number is the quality bar: the one the user chose, or the default. The test says what clears it, for example that the lower end of the interval over tasks is at or above the bar. The bar decides what is kept and never what is tested, so expecting a smaller model or lower effort to score worse is no reason to leave it unmeasured. A point estimate within the noise of the bar gets another pass before being called either way.